**Entering a prompt by speaking versus hearing Claude reply**

A person who only wants to avoid the keyboard when writing a prompt needs their speech turned into text, and that is what dictation does in Claude. A person who wants to talk and also listen, with Claude answering in a spoken voice, needs a conversation that runs in both directions. That second experience is Claude voice mode, a beta feature offered on Free, Pro, Max, Team, and Enterprise plans.